**Q: I've taken minutes for years, and the judgment call is always how much discussion to record. We go into detail on acquisitions and keep routine items brief. Does the board-minutes skill in claude-for-legal support that mix?**

It does. The board-minutes skill in Anthropic's corporate-legal plugin calls that approach hybrid: full narrative for major items (acquisitions, financials, significant approvals) and action-only treatment for routine ones. The skill agrees with you about the difficulty, saying, "The hardest part of minutes is deciding how much discussion to capture." Its answer is to have Claude follow exactly the house format shown in your seed documents, which serve as the template. It recognizes three formats: long-form narrative, action minutes and hybrid.